# Briefing: Anthropic's accelerated biomolecular modeling kits

**What it is.** Anthropic's September 2026 research post on biomolecular modeling links to a public release of accelerated builds at `github.com/anthropics/uplifting-biomolecular-modeling`. The release holds 36 kits, one per tool.

**Status.** The release dates from 17 September 2026. It is published as-is and is not maintained, and it had not changed by 27 October 2026.

**Kits used in binder design.** The guide for Binder Gauntlet, Anthropic's Claude Code skill for designing de novo miniprotein binders, picks out these kits:

- Generators: RFdiffusion, RFdiffusion3, BindCraft (the `colabdesign` kit), PXDesign, BoltzGen, Proteina-Complexa, Genie 3, mosaic and the ESM cookbook's gradient-guided binder design through ESMFold2
- Sequence design: ProteinMPNN, with its soluble weights
- Structure prediction: ColabFold, Boltz-2, Chai-1, Protenix, OpenFold3 and ESMFold2, including ESMFold2's fast, alignment-conditioned and no-alignment variants
- Interface scoring: AF2 initial guess

**A gap.** RFD4-Proteina has no kit. It is installed from its own repository, `RosettaCommons/RFD4-Proteina` on GitHub, and the guide says to read its model card at `huggingface.co/nvidia/RFD4-Proteina`.

**Licensing.** Three layers apply. The kit code is under Apache-2.0. Every upstream tool keeps its own licence, which sits in that kit's folder. Model weights are outside the release altogether: they come from their providers on the providers' own terms, and each kit's `STOCK.md` names those terms. The Binder Gauntlet guide advises checking each upstream licence as one would for the tool itself and recording the builds used in the run notes.